**The seed fixture of the MongoDB Atlas recipe**

The seed fixture is the sample transaction data for the Claude Cookbook recipe "Fraud Review Agent with MongoDB Atlas and Claude Managed Agents". It is loaded from `example_data/mongodb_on_cma/` and ships with precomputed embeddings. As a result, seeding the collection and building the indexes both run with no embedding provider key. The recipe's Python helpers load it into the `pymongo` collection `coll`:

```python
docs = prepare_seed(load_seed(), now=datetime.now(UTC))
count = seed_collection(coll, docs)
print(f"seeded {count} transactions")
```